**Decision Guide: When the privilege-log-review Skill Refuses, Asks or Holds Back**

The privilege-log-review skill belongs to the litigation-legal plugin in Anthropic's claude-for-legal repository. Several situations change what it tells Claude to do.

**If the matter is missing from the matter log, refuse.** The check is against `~/.claude/plugins/config/claude-for-legal/litigation-legal/matters/_log.yaml`, and this conflicts gate is unbypassable. The user is routed to `/litigation-legal:matter-intake` so that the conflicts check runs and the workspace is set up. The skill adds that a privilege log review is work product that needs to live in the matter file.

**If matter workspaces are enabled and no matter is active, ask.** Workspaces are on by default in this plugin, giving every case its own. The user either runs `/litigation-legal:matter-workspace switch <slug>` or says `practice-level`. With a matter active, its `matter.md` is loaded and outputs are written to `~/.claude/plugins/config/claude-for-legal/litigation-legal/matters/<matter-slug>/`.

**If another matter's files look relevant, leave them unread** unless `Cross-matter context` is `on`.

**If documents came from disclosure in England & Wales, the implied undertaking applies.** The skill's account of CPR 31.22 is that such documents may be used only for the purpose of the proceedings in which they were disclosed, unless the court gives permission, the disclosing party consents, or the document has been read in open court. Using them without permission for another matter, another claim or a commercial purpose is a contempt.

**If documents came from US discovery, check the order.** According to the skill, protective orders and Rule 26(c) may impose similar limits. Elsewhere, comparable restrictions commonly apply and the local rule should be checked.

**If the text behind a citation is unavailable, say "could not check".** The word "confirmed" is never used in that case, because a false positive lets a bad cite through and is worse than admitting the check could not be done.